Cache writes and cache reads both cost 50% less when the Claude API request that carries them is submitted asynchronously in bulk, because that discount reaches all of the request's tokens. A backfill whose requests share one long cached system prompt can therefore collect both savings at once. It cannot count on a hit for each request, since hits among concurrently running requests are best-effort, with no guarantee. The combination at work here is batch processing on top of prompt caching.